**Q: No display here. How do I review skill-creator test outputs?**

You review them in the chat. The Claude.ai instructions of the skill-creator skill, in the anthropics/claude-plugins-official repository, cover cases where Claude can't open a browser, for example because Claude.ai's VM has no display or because it's on a remote server. Claude is told to skip the browser reviewer entirely and present results directly in the conversation, showing the prompt and the output for each test case.

When an output is a file that you need to see, such as a .docx or .xlsx, Claude saves it to the filesystem and tells you where it is so you can download and inspect it. Feedback is requested inline, with a question like "How does this look? Anything you'd change?"